**What the Block nonessential telemetry switch sets**

On the **Telemetry & updates** page of the Enterprise Admin Console, an administrator of Claude Desktop on third-party (3P) finds a switch named **Block nonessential telemetry**. Turning it on ends product analytics and Claude Code's other nonessential requests to Anthropic, and it also keeps Claude Code from automatically updating plugins in Code sessions. The key behind the switch is `disableNonessentialTelemetry`. Organizations that use a bootstrap server start with this key at `true` by default.